**The @-mention in Claude Tag channels**

An @-mention of Claude guarantees a response in any Slack channel where the Claude Tag app has been added. It is not the only trigger. Claude Tag may also answer a message that contains no mention if it judges that a reply is warranted, and after a thread becomes active, it follows the replies posted in that thread.